**My guess is that wiring Claude into Bito Wingman was a slog. Did Bito say so?**

Bito's CEO said the opposite. Amar Goel, quoted in Anthropic's case study on Bito, called the work of integrating Claude in Bito Wingman, the company's coding agent, "seamless due to Anthropic's well-structured API and documentation." He also credited the extended context window, meaning the amount of material the model can take in at once. By his account, it enabled Bito's AI Code Review Agent and Wingman "to analyze entire code files and complex pull request diffs, providing detailed suggestions and architectural insights."